On Monday morning, a nightly provisioning script at a game studio has stopped working. Tomasz, who maintains it, suspects that someone removed the administrative credential it depended on during a weekend cleanup, and asking around in chat has produced no answer.

He can check the Compliance API's activity feed instead. Deleting an admin API key is recorded there as an `admin_api_key_deleted` activity:

```http
GET /v1/compliance/activities?activity_types[]=admin_api_key_deleted
```

The `admin_api_key_id` field holds the tagged ID of the deleted key, so Tomasz compares it with the ID of the key his script used. The record also includes an `actor` object and an optional `created_at` timestamp saying when the activity occurred. The `activity_types[]` filter cannot be combined with `exclude_activity_types[]` in the same request.